The owner of a wholesale bakery insists on seeing every script before it rewrites next week's production plan. The developer lets the server judge each action and assumes that anything important will reach the owner.

That assumption is wrong. The `auto` permission policy in Claude Managed Agents is not a human checkpoint: a call that the server determines to be safe runs before any person sees it, and its effects may not be reversible. When a person must review a tool's calls first, set `always_ask` on that tool. The toolset's default can stay on `auto`:

```json
{
  "type": "agent_toolset_20260401",
  "default_config": { "permission_policy": { "type": "auto" } },
  "configs": [
    { "name": "bash", "permission_policy": { "type": "always_ask" } },
    { "name": "web_fetch", "enabled": false },
    { "name": "web_search", "enabled": false }
  ]
}
```

Each `bash` call now pauses until the application answers with a `user.tool_confirmation` event carrying the owner's decision.